Lena has pushed a Claude apps gateway image to Amazon ECR and needs to tell ECS Fargate how to run it. The gateway is the private endpoint that connects Claude Code to Amazon Bedrock. Anthropic's worked AWS example, which is not a supported production deployment, gives her this task definition with a single container, `gateway`, on port 8080:

```json
{
  "family": "claude-gateway",
  "networkMode": "awsvpc",
  "requiresCompatibilities": ["FARGATE"],
  "cpu": "1024",
  "memory": "2048",
  "runtimePlatform": { "cpuArchitecture": "X86_64", "operatingSystemFamily": "LINUX" },
  "executionRoleArn": "arn:aws:iam::<account-id>:role/claude-gateway-execution",
  "taskRoleArn": "arn:aws:iam::<account-id>:role/claude-gateway-task",
  "containerDefinitions": [
    {
      "name": "gateway",
      "image": "<account-id>.dkr.ecr.<region>.amazonaws.com/claude-gateway:<version>",
      "portMappings": [{ "containerPort": 8080 }],
      "secrets": [
        { "name": "GATEWAY_JWT_SECRET",   "valueFrom": "<gateway-jwt-secret ARN>" },
        { "name": "OIDC_CLIENT_SECRET",   "valueFrom": "<gateway-oidc-client-secret ARN>" },
        { "name": "GATEWAY_POSTGRES_URL", "valueFrom": "<gateway-postgres-url ARN>" }
      ],
      "logConfiguration": {
        "logDriver": "awslogs",
        "options": {
          "awslogs-group": "/ecs/claude-gateway",
          "awslogs-region": "<region>",
          "awslogs-stream-prefix": "gateway"
        }
      }
    }
  ]
}
```

She fills in her account ID, region, image version and secret ARNs, saves the file as `claude-gateway-task.json`, and registers it:

```bash
aws ecs register-task-definition --cli-input-json file://claude-gateway-task.json
```

The `X86_64` architecture has to match the image, which is built for `linux/amd64`. For Fargate on ARM64 (Graviton), she would build `linux/arm64` with the `linux-arm64` binary and set `cpuArchitecture` to `ARM64`.